Sending `user.define_outcome` to a Claude Managed Agents session starts an iterate loop graded by a rubric, that is, repeated work assessed against a set of grading criteria. It is a separate event type from `user.message`, which simply sends a user message. An application submits it the way it submits other session events, with `POST /v1/sessions/{id}/events` over HTTP or `client.beta.sessions.events.send` in the Python SDK.